**Q: Thumbs up/down in Claude for Work: what gets saved, and for how long?**

Anthropic stores the entire related conversation, for up to 5 years, in its secured back-end. This applies when a user of an Anthropic commercial product, such as Claude for Work, gives feedback with the thumbs up/down button.

The stored record is wider than the single reply that you rated. It includes:

- any content in the conversation
- custom styles
- conversation preferences
- model settings

If you rate the last answer in a long chat, expect the earlier messages of that chat to be kept with it. Raw content from connectors such as Google Drive is not part of the feedback data, although it may be included if it was directly copied into the conversation with Claude.